**Q: I tapped `Esc` out of habit in my Claude Code terminal and now nothing is happening on my pull request. Shouldn't it have asked before quitting?**

It doesn't ask. In a terminal, one press of `Esc` or `Ctrl+C` can end a watch with no confirmation. (A watch is the continuing work that Claude does on your pull request after `/ship` reviews it or after you type `/steward`.) That is true whether you press the key at the prompt or while Claude is working.

The Desktop app has a similar effect: stopping Claude there can end the watch too. Look in the session for a line that starts `Stopped watching`, and type `/steward` if you want Claude to pick the pull request up again.